**Q: When was the MCP Interceptors Working Group chartered? I'm trying to work out how current the statuses of its work items are.**

The changelog of the group's charter recorded the initial charter on 2026-04-21. That charter set up a Model Context Protocol (MCP) Working Group to standardize how context operations are intercepted, validated and transformed, through a new primitive with two types, validators and mutators. Read the work item statuses against that date. The charter showed SEP-1763: Interceptors as Draft; the sample interceptors and the Go and C# SDK reference implementations as In Progress; and the common sidecar runtime and the CLI client as Ideating. It also set a biweekly 60-minute working session for technical discussion and proposal review.